Someone just starting with Claude who has no plugin yet can get guided help with the first setup. A plugin packages a role's skills together with connectors to that role's tools, and one command leads a newcomer through adding the first plugin and getting connectors in place. That command is `/setup-claude`.